**Q: I jump between about a dozen repos a week, and I'd hate to configure Claude Code again in each of them. Is there one spot for my own preferences? And do I have to spell out every option?**

Put your personal preferences in `~/.claude/settings.json`. Claude Code applies that file to every project you open, so one file covers all of your repositories.

You only list the keys you want to change, because anything missing from the file keeps its default. A short file like this one is complete:

```json
{
  "editorMode": "vim",
  "spinnerTipsEnabled": false
}
```

It turns on Vim keybindings in the prompt and hides the tips that rotate under the spinner, while everything else stays at its default. Save it as valid JSON, since Claude Code doesn't accept comments in a settings file.